**A colleague swears she took a Claude Academy course, but it isn't among our organization's enrollments in the Admin API. How is ownership decided?**

It depends on which of two events happened first.

If she first enrolled in the course on Claude Academy, the enrollment counts toward whichever organization or personal account she was signed in to at that moment.

If she first brought the course over from Skilljar, the former course site, it counts toward the organization or personal account she was signed in to when she first brought courses over. When any of those courses counts toward your organization, ones arriving from Skilljar afterward can too.

The Admin API lists only enrollments counting toward your organization, so ask whether she was using a personal account.